Claude Fable 5.2, Claude Opus 5.6 and Claude Sonnet 5.6 mark the difference between the two AWS routes for compaction and preserved thinking, a Messages API beta that lets thinking remain valid in turns kept after an API-written summary. Claude Platform on AWS supports all three. Amazon Bedrock lists none of them; its support stops at Claude Fable 5.1, Claude Opus 5.5, Claude Sonnet 5.5 and Claude Haiku 5.5, which Claude Platform on AWS also covers.